`schemars` is a Cargo feature of the `anthropic` crate, the Anthropic Rust SDK (beta) for the Claude API. The SDK's examples for typed tools and for structured outputs both enable it with the command below. That single command adds three crates, `anthropic`, `schemars` and `serde`, and switches on two features, `anthropic/schemars` and `serde/derive`.

```bash
cargo add anthropic schemars serde --features anthropic/schemars,serde/derive
```